Reasoning first, answer second, completion last: that was the order in which Claude Sonnet 5.5 streamed its response to a scheduling puzzle about five talks. The thinking block, a summary of 777 characters, was fully finished before any of the final answer's text block began. The run is the streaming example in the Claude Cookbook's extended thinking notebook, made with `client.messages.stream` in Python and the settings below. Since thinking on Claude Sonnet 5.5 is adaptive, other prompts may produce no thinking block at all.

```python
thinking={"type": "adaptive", "display": "summarized"},
output_config={"effort": "xhigh"},
```